**Q: I'm new to Claude Code and just opened `/diff` in fullscreen rendering. Can I compare against my branch instead, and how do I reach the files that don't fit in the list?**

Press Ctrl+X B to change what the diff panel compares against. That key runs `app:cycleDiffBase`, which steps the comparison base through three options in order: this session, uncommitted, then branch.

When the file list overflows, scroll it up with Ctrl+Up or Meta+Up (`app:diffFileListUp`) and down with Ctrl+Down or Meta+Down (`app:diffFileListDown`).

All three actions are handled by `cc-plugin-diff`, the built-in mod that draws the fullscreen diff panel. To pick different keys, run `/keybindings`, then bind `app:cycleDiffBase` in a `DiffPanel` block and the two scrolling actions in a `Global` block.